A help desk admin collects screenshots of HTTP 502 errors from several Slack channels and finds that the wording varies. All come from Claude Tag's federated agent access and begin `injection failed ("<connection name>")`.

The reason can end there, or add that the sign-in was refused, that no identity token was issued, or that the connection isn't available in this channel. The name can be missing, for example where Claude has channel-only access.

For no token issued or connection unavailable, she does what the reason says or checks where the connection applies, noting whether the channel has guests or is shared. For other reasons, if the connection works in other channels, she first checks that her rule allows this channel's agent. An AWS reason about the hostname, a public AWS page, body size, or chunked signing is handled separately, as a request failing after a successful sign-in.